Report creation was where organizer Evan Dreyer saw the widest gap between AI models during the campaign to remove lead cables from Lake Tahoe. The other models he tried gave much lower quality, he said, and "It wasn't even close." His team needed a tool that could handle large amounts of technical content and supply reliable analysis for communicating with stakeholders, and Anthropic's case study gives those as the reasons the Tahoe Lead Removal Project chose Claude.